"Do we need to pick a number for how much the model exerts itself?" Anselm asks in the team chat of a company that writes grant applications for small nonprofits. They are about to adopt Claude Opus 5, and nobody wants to guess.

The setting in question is `output_config.effort`. On Claude Opus 5, its default is `high`. The `claude-api` skill, an open-source Agent Skill bundled with Claude Code, includes effort calibration in its `migrate` subcommand: it recommends an effort starting point that suits the target model.

```text
/claude-api migrate this project to Claude Opus 5
```

For Claude Opus 5, the recommended starting point is that default, `high`. The recommendation depends on the model. For coding and agentic use cases on Claude Opus 4.8 and Claude Opus 4.7, the skill suggests `xhigh` instead.